Two harness habits alter sent history and cost Claude Mythos 5.1 its preserved `thinking` blocks on the Claude API, but their remedies differ. In the first, a reminder is added for one turn and deleted on the next; it gets reworked into an append-only form, and its class is Tier 2, fixable. In the second, stored messages drift as they are converted through an SDK or the application's domain model; no product feature depends on that drift, so it is just eliminated, and its class is Tier 1, accidental.